**Why stored entries may not match byte for byte**

Comparing a transcript entry read from Postgres with the original as raw bytes can report a difference even when the content is the same, because the object keys may have changed order. The Claude Agent SDK for TypeScript is unaffected, since it performs no such comparison, and the behavior breaks no contract. Don't write byte-level comparisons in your application. The reordering comes from the `jsonb` storage used by the reference Postgres `SessionStore` adapter.